**The "Handlers" group of the Zoom Video SDK for Windows**

`IZoomVideoSDKPasswordHandler` is the password handler, and it is the first of six classes listed as handlers in the Zoom plugin's Windows API reference in Anthropic's knowledge-work-plugins repository. `IZoomVideoSDKRecordingConsentHandler` covers recording consent. `IZoomVideoSDKCameraControlRequestHandler` covers camera control requests, and `IZoomVideoSDKRemoteCameraControlHelper` covers remote camera control. `IZoomVideoSDKProxySettingHandler` deals with proxy settings, while `IZoomVideoSDKSSLCertificateInfo` carries SSL certificate info. Two of the six end in `Helper` or `Info` yet sit in this group.